"Restrict verified-domain connectors to your enterprise" has Enterprise-wide scope in Claude. On the Enterprise plan, it is managed at the parent organization level, and it applies to every child organization under that parent. When it is on, only Claude accounts in the Enterprise organization can connect supported connectors, such as Slack or Google Drive, using an email address on the organization's verified domains.